Sofia designs interfaces for a warehouse inventory tool. Each project begins when an analyst hands her a finished spec, and she spends days working out what it means. The team's design standards live in a slide deck that nobody keeps current.

That handoff is the traditional Design stage of the software development lifecycle (SDLC): analysts write a spec, and designers parse it. In Claude Academy's AI-native SDLC playbook, the Design stage works differently. Requirements and design are compressed into one working session with an agent. The session is guided by standards encoded as skills, the machine-readable form the playbook uses for institutional knowledge, and versioned in Git. For Sofia's team, this means turning the slide-deck standards into skills, keeping them under version control, and settling requirements and design together with the agent rather than in two separate steps.